**We want Anthropic to accept tokens from our own identity provider for workload identity federation. How do we tell it to trust that provider?**

Register the provider as a federation issuer. In the Claude API, `POST /v1/organizations/federation_issuers` (Create Federation Issuer) records an external OIDC issuer that Anthropic will trust for workload identity federation in your organization, for the RFC 7523 jwt-bearer grant. The call needs an OAuth access token with the `org:admin` scope; Admin API keys don't work. The response is a `FederationIssuer` object whose `type` is `"federation_issuer"`.

```bash
# $ORG_ADMIN_TOKEN holds an OAuth access token with the org:admin scope
curl https://api.anthropic.com/v1/organizations/federation_issuers \
    -H 'Content-Type: application/json' \
    -H 'anthropic-version: 2026-10-21' \
    -H "Authorization: Bearer $ORG_ADMIN_TOKEN" \
    -d '{
          "issuer_url": "https://token.actions.githubusercontent.com",
          "name": "github-actions"
        }'
```